A junior developer at a furniture retailer sent a sofa photo to Claude from Python and got a response object back. He needs only the written description as one plain string to store in the product database, and he isn't sure how to pull it out.

In the Anthropic Python SDK, the reply's `content` is made up of blocks, each with a `type`. The Claude Cookbook image tutorial, published March 3, 2024, keeps only the blocks whose `type` is `"text"` and joins their `text` values together:

```python
response = client.messages.create(model="claude-opus-5-5", max_tokens=2048, messages=message_list)
description = "".join(block.text for block in response.content if block.type == "text")
print(description)
```

In this snippet `client` is an `Anthropic()` instance, and `message_list` holds the user message with the image and the instruction. The `if block.type == "text"` filter means `.text` is read only from text blocks, and the join yields one string for his database field.